**Q: My professor's old exams are from a different course than mine. I figure they still show her style, even if the topics don't help. Does the law-student exam-forecast skill see it that way?**

It does. According to the exam-forecast skill in the claude-for-legal law-student plugin, when past exams come from different courses by the same professor, some patterns transfer and others do not. Question style transfers, and so does the policy versus doctrine ratio. Subject-specific patterns do not transfer. The skill's intake step asks directly whether your exams are from the same course or from different courses by the same professor, so tell it which is which when you share them.